**Q: I run the Claude Agent SDK with `bypassPermissions` and a short `allowed_tools` list, so Claude is limited to those tools, right?**

No. The `bypassPermissions` permission mode auto-approves tool uses without prompting, and that includes calls to tools you didn't list in `allowed_tools`. The list doesn't act as a restriction in this mode. What the mode leaves unapproved is the set of actions that no permission mode auto-approves.

Claude has full system access under `bypassPermissions`, so use it only in controlled environments where you trust all possible operations. To block a tool, use a deny rule, for example through `disallowed_tools`, because a matching deny rule denies the call even in this mode.